**Does naming my own fallback model need a different beta from the default refusal fallback? C#, Claude API.**

The beta is the same one, `server-side-fallback-2026-07-01`. What changes is the value of `Fallbacks` on the `client.Beta.Messages` call. The array form lists explicitly the models that may serve a refused request:

```csharp
Fallbacks = new([new("claude-opus-4-8")]),
Betas = ["server-side-fallback-2026-07-01"],
```

Keep the outer `new(...)`, because in the Anthropic C# SDK a bare `[...]` doesn't compile on the request. The array form shares the platform limit of the `"default"` form: both are documented only for the Claude API and Claude Models on Google Cloud (Anthropic managed). A `claude-sonnet-5-5` request may name only `claude-sonnet-5`, and a `claude-sonnet-5-6` request only `claude-sonnet-5-5` and `claude-sonnet-5`.